Claude Code's network reach is defined by the allowed domains that an organization's platform lead sets in Claude Code's managed settings. It poses the same question as connector access in Claude Enterprise, namely what Claude can reach, but applied to the network. For that reason, the allowed domains should be raised in the same conversation as the organization's list of connectors.